A customer who wants to know why their system was connected one way and not another can open `connector-output/connection-plan.html`. That file lists each rung of the access ladder with the call that checked it, and it explains the chosen rung, the reasons, the rejected options and what is lost by not sitting one rung higher. The chat reply opens with the recommendation, status, three questions and a comparison of manual, export and API routes, and names the file. The Claude for Manufacturing `custom-connector` skill calls this explanation the tier decision record.